A language-school platform is testing Claude models beyond Opus and Sonnet for grading essays. Grading takes several steps, so the developer wants only candidates that can work through a problem before they answer.

Claude Platform calls that ability thinking, and three other model families include supported models:

- Haiku: `claude-haiku-5-5` and `claude-haiku-4-5-20251001`
- Fable: `claude-fable-5-2`, `claude-fable-5-1` and `claude-fable-5`
- Mythos: `claude-mythos-5-2`, `claude-mythos-5-1`, `claude-mythos-5` and `claude-mythos-preview`

All nine belong on the shortlist. In the Messages API, thinking is on by default; where it is off by default, the developer sets the `thinking` parameter to enable it. Whichever model is tested, thinking counts toward `max_tokens`, so the limit needs room for both the reasoning and the written feedback.